Nearly every patch from a veterinary-clinic scheduling vendor's coding agent passes its tests, yet the agent is the company's largest line item. It runs Claude Fable 5.1, picked on the assumption that the dearer model must be the better one.

When two models both come close to the ceiling of a benchmark, the extra price may buy nothing. On Anthropic's SWE-bench Pro subset, whose scores are not comparable to the public leaderboard, Fable 5.1 at its default `high` effort solved 92.3% of tasks in a single run, at $1.19 USD per solved task. Claude Opus 5.5 at its default `medium` solved 92.8% at $0.22 USD. The scores matched inside run-to-run noise, both models largely saturate that subset, and Opus 5.5 cost about a fifth as much.

The vendor should replay its recent tickets on Opus 5.5 at default effort and compare cost per solved ticket.